# The pin as the hinge of a plugin release pipeline

In the Plugins API for Claude Enterprise, the served version is the version of a plugin that members receive. Setting `served_version_id` with `POST /v1/organizations/plugins/{plugin_id}` pins an organization-owned plugin, and that act divides a release pipeline into a setup phase and a repeating phase.

## Getting to the pin

A new plugin passes through three steps first: finding a `manual` marketplace, creating the plugin from the first build with `POST /v1/organizations/plugins`, and checking that version's content scan. An existing plugin in a `manual` marketplace takes a shorter route. Its maintainers decide which version should be served, keep that ID, and begin with the scan check, whether the plugin is already pinned or not.

Pinning goes ahead when `content_scan` is `null`, or `completed` with `pass` or `warn`. Other results have to be dealt with beforehand.

## What the pin changes

Naming the version that is already served is a valid request. It sets the pin through the API, replacing a pin set any other way. Uploads that follow are stored and not served. The change is permanent, so each later build reaches members only by promotion.

## The repeating phase

| Stage | Action |
| --- | --- |
| Upload | Note `latest_version_id`, then `POST /v1/organizations/plugins/{plugin_id}/versions` |
| Scan is `null`, or `completed` with `pass` or `warn` | The build may be promoted |
| Scan shows anything else | Keep the version's ID and hold the build for this run |
| End of every run | Set `served_version_id` to the version you want served |

The last row applies to held builds too. Each successful request renews the API-set pin, under which a version that an administrator saves in claude.ai is stored and waits to be chosen.